**The name entered at creation**

The name of an MCP tunnel (research preview on Claude Platform) is its label in three places in the Claude Console: the tunnel list, the detail page, and the agent MCP server picker. You type it into the **Create tunnel** dialog box, where it is required. The domain is separate and needs no input, since a value of the form `abcd1234.tunnel.anthropic.com` is assigned automatically.